**Q: Our staff are spread across several states. Once the wage-hour-qa skill in Anthropic's employment-legal plugin has run the federal overtime numbers, is the calculation done?**

Not yet, because the skill adds what it calls a state overlay. It notes that many states have longer lookback periods, higher overtime multipliers such as daily overtime and double-time, and different regular-rate rules than the federal Fair Labor Standards Act. Claude is told to check state wage-and-hour law for the jurisdiction identified in the skill's first step and to flag where state law compounds federal law (a higher cap) or replaces it (a different rate). The skill names California, New York, Massachusetts and Washington as the most frequent overlay hits.